**Q: I'm a member of our GitHub org, and my understanding was that membership is all you need to publish an MCP server under the org's name. Still true?**

Not any more. To publish to the official MCP Registry under an organization namespace, `io.github.<orgname>/*`, you must be an Owner of that organization. The registry, which is in preview, checks your membership role and grants the organization namespace only to admins. The rule stops someone who merely belongs to an organization from publishing or overwriting servers under its name.

GitHub authentication always grants your personal namespace, `io.github.<your-username>/*`, so you can still publish there. An Owner also needs a path that can prove the role: GitHub Actions or a suitable Personal Access Token. The interactive `mcp-publisher login github` flow cannot currently publish to an organization namespace.